**Q: We run an OAuth authorization server and are adding support for Client ID Metadata Documents so MCP clients can use it. Is there a security checklist we're obliged to read?**

Yes. The Model Context Protocol (MCP) authorization specification, version 2026-07-28, says that an authorization server implementing Client ID Metadata Documents MUST consider the security implications laid out in Section 6 of the OAuth Client ID Metadata Document specification. MCP calls out three areas as key considerations. The first is protecting the authorization server from abuse, which covers Server-Side Request Forgery risks when it fetches the documents. The second is the risk carried by `localhost` redirect URIs, which the documents cannot protect from impersonation on their own. The third is trust policies, meaning rules about which documents the server accepts.